Owen administers the relay server that sits between his company's study app and Anthropic's API. The relay passes along only a fixed list of headers. The iOS team is about to start attributing requests to individual users, and he needs to know what to add.

The team uses Claude for Foundation Models, the beta Swift package for the OS 27 betas, with a profile ID for each user:

```swift
ClaudeLanguageModel(name: .opus5_5, auth: auth, userProfileID: profileID)
```

In this call `auth` is the credential mode and `profileID` comes from the backend's user profiles. When `userProfileID:` is set, the package sends the ID in the `anthropic-user-profile-id` header on every request, along with the `user-profiles-2026-08-18` beta. With `.proxied` authentication, where the company's relay adds the credential, the relay has to forward both headers. The API also checks the ID, so an unknown ID fails the request.